**Words where a picture was expected**

While working in Claude Code, a freelance developer named Owen asks for a capture of a landing page design in Figma. He expects an image and gets a description of it. He wonders whether he set something up wrongly.

This matches a limitation noted on the Figma connector's listing in the Claude marketplace. The Figma MCP server has a tool called `get_screenshot`, and the listing says it is currently limited to returning a description of screenshots in Figma when it is called in Claude and Claude Code. The note names both products, so moving from Claude Code to Claude would give Owen the same kind of result.

Alongside the note, the listing points to Figma's developer terms at https://www.figma.com/legal/developer-terms/. For now, Owen should plan on `get_screenshot` giving him a description in either product.